Occasionally a crime-fiction writing aid shows authors a blank panel where a suggestion should be. The code, ported from Claude Haiku 4.5 to Claude Haiku 5.5, displays the reply without checking why the model stopped, and the developer assumed that a declined request would be passed to some backup automatically.

Claude Haiku 5.5 runs safety classifiers that can decline a request. A declined Messages API request comes back with:

```text
stop_reason: "refusal"
```

Claude Haiku 5.5 has no server-side fallback, so no backup takes over on the platform's side. What happens next is up to the application. The writing aid should read `stop_reason` on every response and add a branch for `"refusal"`, for example one that tells the author the request was declined and invites a rephrased one. This handling is part of migrating to Claude Haiku 5.5 from any earlier Haiku model.